Tome's approach, according to Anthropic's case study, focuses on extracting and synthesizing insights rather than just generating content. The company is described as moving beyond simple intent signals, such as job changes or website visits. Its aim is to uncover true strategic alignment between companies and products, using an AI sales assistant powered by Claude.